Helga, a retired accountant, is thinking of filing a complaint after an Anthropic research interview. She wonders whether Anthropic may look at the interview records to work out what happened.

The Supplemental Anthropic Interviewer Privacy Policy lists investigating and resolving disputes as a purpose for processing Study Participation Data, which means her responses, associated account data, and study and participation metadata such as timestamps and session identifiers. A separate listed purpose is investigating and resolving security issues. Both rest on the same two legal bases: legal obligation and legitimate interests. For disputes, Anthropic cites its interest in fully understanding and making reasonable efforts to resolve customer complaints, with a legal obligation in some cases. For security, it cites protecting user data and systems from intrusion or compromise, plus a legal obligation to provide adequate security safeguards.